# Questions and answers: roles, workspaces, profiles and Claude Tag in the Anthropic TypeScript SDK

**Which field should code read for the name of an RBAC role?**
Read `display_name`. Version 0.132.0 (2026-10-07) of the Anthropic TypeScript SDK added it to RBAC (role-based access control) roles and deprecated `name`.

**What did the RBAC Role read endpoints gain afterward?**
Source and error codes were added to them in 1.9.0 (2026-11-16).

**When did list workspaces get `include_default` and `ids`?**
The `include_default` parameter came in 0.132.0, and the `ids` filter followed in 1.5.0 (2026-11-04).

**Which resources received `user_profile_id` in 1.4.0?**
Workspaces and External Keys both did, on 2026-11-02.

**Are User Profiles generally available?**
Yes. Version 0.136.0 (2026-10-20) made them generally available, and 1.1.0 (2026-10-21) extended them with enforcement status, actions and a filter.

**Which organizations were the Claude Tag endpoints added for?**
They were added for Claude Enterprise organizations, in version 1.3.0 (2026-10-23).

**Where does `reply_mode` live?**
It belongs to Claude Tag Slack channel settings and was introduced in 1.8.0 (2026-11-10). The analytics summaries and users reports received Claude Tag metrics in that release as well.

**How are a Claude Tag Bundle's instructions set and read?**
Update Bundle sets them. It arrived in 1.9.0, which also started returning `instructions` on Bundle.